**`ant beta:agents update` in the Eval-Driven Agent Development workshop**

`ant beta:agents update` is the `ant` CLI command that the Eval-Driven Agent Development workshop in anthropics/cwc-workshops uses to update an existing agent. It takes the agent's YAML file as piped input:

```
ant beta:agents update < ./resources/agent.yaml
```

Afterwards the `version` key in that file is bumped to the new version given in the response, as in this change from 1 to 2:

```diff
  id: agent_abc123...
- version: 1
+ version: 2
  name: workshop-pptx-01-polish
```